**Can someone show real numbers for a one-hour coding session on Claude Managed Agents, with and without caching?**

Take Claude Opus 5.6 with 50,000 input tokens and 15,000 output tokens. Input at $4 per million tokens (MTok) is $0.20, output at $20/MTok is $0.30, and one hour of runtime is $0.08. The total is $0.58 USD.

Now suppose prompt caching is active and 40,000 input tokens are cache reads. Claude Opus 5.6 bills those at 0.05x its input rate, which is $0.008. The remaining 10,000 uncached tokens cost $0.04, output and runtime are unchanged, and the total is $0.428 USD. Cache read prices differ by model, so don't assume 0.05x elsewhere. On Amazon Bedrock, AWS bills sessions and these rates don't apply.